A home tinkerer buys a gadget and finds it refuses to run her altered version of its software, even though the maker can update it. She wonders whether any license was written with this in mind. The preamble of the GNU General Public License version 3 was; its text appears in the third-party notices of the GitHub repository anthropics/skills, covering FFmpeg 7.0.2.

The Free Software Foundation calls such devices "fundamentally incompatible with the aim of protecting users' freedom to change the software." It says the pattern occurs in products for individuals to use, and that it designed this version of the GPL to prohibit the practice for those products. It stands ready to extend the provision to other domains in future versions if needed. The preamble also warns that patents could make a free program effectively proprietary, and says the GPL assures that "patents cannot be used to render the program non-free."